Checking that the deployed preview URL can be reached is the job of the harness's end-to-end smoke tests in Anthropic's archived Long-Horizon Coding Agent Demo (the harness being the code that runs the agent, as opposed to the app it builds). The staging CloudFront URL is targeted through the Playwright config `playwright.config.staging.ts`. ONBOARDING.md lists the run command as:

```bash
npm test:e2e
```

The Playwright tests themselves are in `e2e-tests/smoke.spec.ts`.